The "cliff" is how Claude Academy's AI Capabilities and Limitations course characterizes the limit of an AI model's context window, the fixed-size workspace that the model attends to. Other properties of AI models degrade gradually, but this limit is hard-edged: things work until they don't. The failure mode is silent truncation, in which content is cut off, and the user won't always receive a warning that it has happened.